One missing piece is enough to send a Claude API latency project down the simpler route of trying a single change. The gap might be the absence of an eval covering the workload, no wish to compare many changes, or no measuring budget either approved or close to approval. Only a project that has all three pieces is suited to weighing many latency changes against each other on its eval, the method known as the measured search.